**Reusing an unchanged system prompt**

An application that gives Claude on Amazon Bedrock the same system prompt on every call can let prompt caching store the processing of that prompt. System prompts seldom change, so they are among the most valuable content to cache. The `system` value is a Python list in which the text part comes first and a marker follows it:

```python
system = [
  {"text": "You are a senior software..."},
  {"cachePoint": {"type": "default"}}
]
```

The marker in second position is called a cache point, and it caches the work on the text above it.